A command-line tool that generates test fixtures waits a fixed five minutes after handing work to an agent, then assumes the job is finished. Short jobs waste time, and long ones get cut off.

The tool is built on Claude Managed Agents (beta), which already provides a signal for this. An agent emits a `session.status_idle` event when it has nothing more to do. The event arrives on the event stream of the session, the running agent instance that performs the task. The developer can delete the timer and watch for that event type. In the Python SDK, with `stream` opened by `client.beta.sessions.events.stream(session.id)` and the user message sent after it opens, the loop looks like this:

```python
for event in stream:
    match event.type:
        case "session.status_idle":
            print("\n\nAgent finished.")
            break
```

The `break` leaves the loop once the agent has gone idle.